Take the three models that Amazon Bedrock supports for mid-conversation effort changes: Claude Fable 5.1, Claude Mythos 5.1 and Claude Opus 5.5. Microsoft Foundry (hosted on Azure) lists no Fable or Mythos model, which removes the first two. The one left is also supported on Amazon Bedrock (`bedrock-runtime`), Claude Platform on AWS, Google Cloud, Anthropic-hosted Foundry and the Claude API. An application that needs the per-message effort beta of the Messages API on all these platforms therefore has one candidate, Claude Opus 5.5.